**Q: If a TRES workbook has By Asset, By Wallet, By Platform and By Position tabs, it's always the Asset Balances report, correct?**

Not always. According to the tres-report-analyzer skill in the TRES Finance plugin for Claude Code, three TRES reports share the tabs `By Asset`, `By Wallet`, `By Platform`, `By Position`, `Cost Basis` and `raw_data`. The columns in `raw_data` tell them apart:

- With a Previous Amount column, the file is Balance Trends.
- Without a Previous Amount column, it is Asset Balances.
- With Historical Balance columns (Time Capsule enabled), it is Historical Balance Format.

The tab names narrow the file down to these three candidates, and the `raw_data` headers settle which one it is.